A civil engineer named Tobias opens a new chat with Claude several times a day. Each time, he starts by typing that he works in metric units and wants assumptions listed before calculations. When he forgets, he has to correct the answer afterward.

The feature for this is Instructions for Claude, an account-wide setting that holds general instructions Claude should consider when it responds. Whatever Tobias enters there is applied to all of his conversations with Claude, so he writes the metric and assumptions preferences once instead of repeating them in each chat.

Because the setting reaches every conversation, it suits preferences that hold across all of his work. Guidance meant for only one job belongs in project instructions, which apply only to chats inside that project.